**`results.jsonl` grows while the eval runs**

`results.jsonl` is filled incrementally by the eval runner in a `/claude-api hillclimb` loop on a Claude-powered app. As soon as a case completes, the runner appends its result. Every pairing of a case with a rep (one repetition of that case) gets its own line, told apart by two keys:

```json
{ "prompt_id": "case_17", "rep": 0 }
```

With `"reps": 2` in `_state.json`, the loop's state file, each case contributes two lines. Appending this way means a crash doesn't lose work that had already finished.